The **Configure** button on **Enterprise Frontier Safeguards**, shown on the Programs page of the Claude Console (platform.claude.com/settings/programs), signals that the selected organization has access to Enterprise Frontier Safeguards (EFS). A company that offers EFS to customers looks for it with the organization that carries customer traffic selected. When the button isn't there, the company waits a few minutes and reloads the page.